Claude Managed Agents on Amazon Bedrock is a beta offering that AWS operates and bills. A developer who uses it sends requests to Amazon Bedrock and signs each one with AWS credentials. Because AWS runs the service, the charges for Claude Managed Agents used this way come from AWS.